"Scaling Claude with Cost Controls," Anthropic's webinar on Claude Enterprise cost controls, lists "Set up in 15 minutes" among the things that viewers will learn. The 15-minute figure is Anthropic's claim, and it covers three items. The first is model defaults and entitlements, the second is per-teammate spend visibility, and the third is plain-English cost answers from Analytics Chat.